The quote flow in Anthropic's example car insurance chatbot begins when a customer expresses interest in a quote. Claude is meant to ask questions that determine quote eligibility and the appropriate quote, adapting them to the customer's responses. It then sends a request to use the quote generation API tool, along with the necessary information it collected. After receiving the tool's response, Claude synthesizes that information into a natural reply and presents the quote.